A marketer who works with Mailchimp, Brevo or Customer.io will find each named as an option in the marketing plugin that Anthropic keeps in anthropics/knowledge-work-plugins on GitHub. The email tool whose MCP server is included with the plugin is Klaviyo. Any MCP server in the same category works, and that category is Email marketing, with the placeholder `~~email marketing`.